A solo developer running a travel-booking assistant has four subagents and no test set at all. He suspects two of them could be folded into the main agent, but he has nothing to score the system with, so he could not tell whether a change made it worse.

Anthropic's single-agent-loop skill, part of the single-agent-loop-kit repository, measures every change against the same eval before and after. An eval here is a set of tasks the system is scored on. For creating one, the skill names a specific command:

```
/claude-api build-eval
```

According to the skill, this command builds an eval set or adapts one. Adapting matters for teams that already have something, because the skill tells Claude to use the team's own evals, runner and idioms and not to bring in a framework.